**Q: After I create a telemetry destination with the Anthropic Terraform provider, what can I read back from it? I'd like to check which auth header it's using.**

A: The `anthropic_beta_telemetry_destination` resource, an OpenTelemetry destination that receives a workspace's exported spans, exposes six read-only attributes: `created_at`, `delivery_health`, `header_names`, `id`, `state` and `updated_at`. The `id` is the destination's unique ID, in the form `tdst_...`.

For your header check, `header_names` gives you the names of the registered request headers and nothing more. Header values are write-only and are never returned, so you can confirm that a header such as `authorization` is registered, but you cannot read its value back.